**Monitoring retention changes and deletions in Claude Enterprise**

An organization may want to check whether its custom retention period for chats or projects was altered, or to review the deletion events that have taken place. On the Claude Enterprise plan, every action and change related to retention is recorded automatically. The place to find that record, covering both setting changes and data deletions, is the audit logs.